**Isn't `/code-review ultra` just `/code-review` with the effort turned all the way up?**

No, the two Claude Code commands get their depth in different ways. The local `/code-review` goes shallower or deeper according to its effort argument. `/code-review ultra` launches ultrareview, a research preview feature that sends a fleet of reviewer agents into a cloud sandbox to explore the change in parallel.

Ultrareview also adds independent verification: every finding it reports has been separately reproduced and verified, which keeps the results focused on real bugs rather than style suggestions. The exception is where ultrareview isn't available, such as on Amazon Bedrock, Google Cloud's Agent Platform, or Microsoft Foundry. There, the ultra command runs a local review.